**Comparison: testing as a standing rule and testing as a first step**

Testing appears in both examples in the appendix (Chapter 08) of Anthropic's guide "Scaling agentic coding across your organization": the sample project-level CLAUDE.md and the test-driven development walkthrough with Claude Code, which uses a user authentication system. The two treat testing differently.

| | Sample CLAUDE.md | Test-driven development walkthrough |
|---|---|---|
| Form | Written rules in a Markdown project file | A numbered sequence of steps |
| When tests run | Before committing | Right after they are written, when they should fail |
| What must be tested | All scheduling logic, with unit and integration tests | Registration, login, password reset and JWT token management |

In the CLAUDE.md file, the Claude Code Guidelines heading opens with "Always run tests before committing: `npm test`". It sits beside three other project rules: TypeScript for all new modules, the API naming convention `/api/v2/tasks/{resource}`, and a ban on committing API keys or database credentials in code. A second testing requirement appears under Current Sprint Focus, where the team records that it is implementing distributed task execution, is concentrating on fault-tolerance and recovery patterns, and requires "unit tests + integration tests" for all scheduling logic.

The walkthrough puts tests ahead of the implementation. Step 1 defines requirements by asking Claude Code to "Create comprehensive tests for a user authentication system with registration, login, password reset, and JWT token management". Step 2 runs them, and failure is the expected result. The suite shown checks successful outcomes and also failures: a duplicate email, a badly formatted email and a weak password at registration, an unknown email and a wrong password at login, and an expired JWT token.